**`prefix_mismatch_behavior: "error"` where enforcement isn't universal**

`prefix_mismatch_behavior: "error"`, set under `thinking.block_binding` with beta `thinking-binding-controls-2026-08-01`, makes the history-editing 400 certain on three models: Claude Fable 5.1, Claude Opus 5.5, and Claude Mythos 5.1 when it runs somewhere other than the Claude API, Vertex or Foundry. That 400 is the rejection of a resent thinking block after the system prompt, tool list or an earlier message changed.

```
thinking.block_binding.prefix_mismatch_behavior: "error"
```

With the field left unset on these models, the 400 is possible but not guaranteed.